Hannah, a privacy lawyer, learns that a supplier will handle her company's data in another country. The supplier's contract says nothing about the legal basis for moving it across borders.

The dpa-review skill in the privacy-legal plugin of Anthropic's claude-for-legal repository treats this as a gap in a vendor's Data Processing Agreement (DPA): without an international transfer mechanism, there is no lawful transfer mechanism. It tells Claude to research the currently operative transfer mechanism for the corridor in question. That research covers the origin and destination jurisdictions, the applicable regime, any adequacy decision, and any supplementary measures. Claude is to cite primary sources and verify that they are current, because adequacy decisions and required supplementary measures change through new Commission decisions, court rulings and regulator guidance.